**The version check on an SSH host**

The version check is a time-limited run in which the remote server of Claude Desktop on 3P, on an SSH host, calls the organization's corporate launcher with the Claude Code engine's path and `--version`. It takes place when Claude Desktop places the engine on the host or checks the one that is already there. The launcher should run that path with `--version` and exit with Claude Code's status. Claude Desktop passes none of its session variables, such as `ANTHROPIC_BASE_URL`, to this run, so their absence must not make the launcher fail.